**Q: What can my bot do when a Zoom Video SDK session asks for a password, or rejects the one it gave?**

It can supply a password or leave. The Zoom plugin's Linux Video SDK session-join example (anthropics/knowledge-work-plugins) has two callbacks for this, `onSessionNeedPassword` and `onSessionPasswordWrong`, and each receives an `IZoomVideoSDKPasswordHandler* handler`. Calling `handler->inputSessionPassword(...)` supplies or retries a password, and `handler->leaveSessionIgnorePassword()` leaves instead. Both calls are commented out in the example, so its handlers only log the event.

```cpp
void BotDelegate::onSessionNeedPassword(IZoomVideoSDKPasswordHandler* handler) {
    printf("[EVENT] Session requires password\n");
    // Provide password if available
    // handler->inputSessionPassword("password");
    // Or leave without password
    // handler->leaveSessionIgnorePassword();
}
```